The developer of a board-game rules helper has been asking Claude in the prompt to answer in JSON and repairing the result with string tricks. She wants to hand the Claude API a schema instead, and she is curious what the API keeps once she does.

The feature she wants is structured outputs, in which Claude's reply follows a JSON schema sent with the request. Its eligibility for zero data retention (ZDR) is qualified rather than full, and restrictions apply to Covered Models. Her prompts are not stored, and neither are Claude's outputs. The one cached item is the JSON schema itself, held for up to 24 hours counted from its most recent use. If she later marks the app's dice-rolling tool with `strict: true`, the same terms cover it, because strict tool use runs through the same grammar pipeline.